**Q: I noticed Reg Monitor is meant to put a header at the top of its work. Where does that text come from, and does anyone need to approve it?**

The wording comes from the deploying team. Reg Monitor is a Managed Agent template in Anthropic's claude-for-legal repository, and its `agent.yaml` includes a headless append, an added block of instructions for the agent. That append instructs the agent to prepend the work-product header found in the team's own configuration. The template's README lists confirming this header among the adaptation steps to complete before trusting the output, and says to verify the header language with the general counsel (GC) before turning this on.